The WorkOS connector for Claude can change a WorkOS workspace as well as read from it. Through it, Claude can create and update organizations, manage users and memberships, configure connections, and run other administrative operations. One condition applies to the riskier ones: an action that is destructive or billing-sensitive requires explicit confirmation before it runs.